Claude auto-connect is a feature for connecting organization members to supported apps, and Anthropic announced in the Claude changelog that it had become generally available. The availability covers eligible Team and Enterprise plans. Anthropic filed the changelog entry under the department "IT and admins", the audience it is aimed at, and titled it "Claude auto-connect is now generally available".